**Q: A few people on my team start work at their desks and finish on the train. Can they move between devices with unified Claude, and does it need access to their laptops to do so?**

They can move. In the unified Claude experience for Claude Enterprise (Chat and Cowork merged), a member can start a task in the desktop app and pick it up on web or mobile. Local access is optional. Members who want it can link their computers through the Claude desktop app, which lets Claude work with local folders, local MCP servers, and applications. That access is governed by your organization's device policies. For web, mobile, and scheduled tasks, it is also governed by the Computer access setting, which controls whether those can use a linked computer.